A skill with side effects, like deploying, committing or sending, can be restricted so that only the user invokes it; a skill that holds background knowledge can be restricted so that only Claude does. The claude-automation-recommender skill (claude-code-setup plugin, anthropics/claude-plugins-official) gives the frontmatter setting for each case in Claude Code:

```yaml
disable-model-invocation: true
```

is the user-only setting, and

```yaml
user-invocable: false
```

is the Claude-only setting. Leaving out both fields is the default, under which either party can invoke the skill.